**Q: I listed `work` in `allowedWorkspaceFolders`, but Claude Desktop allows nothing there on our SSH host. What's wrong?**

The path is relative. Claude Desktop v3.6556.1 (2026-10-22) made an `allowedWorkspaceFolders` entry on an SSH host be left out, allowing nothing, unless it is a full path for that host with no `..` in it. Write `~/work` instead of `work`. On Windows, write `C:\work`, because `\work` does not count as a full path.

Symbolic links can cause the same symptom on SSH hosts. A symbolic link that you list inside another listed folder is left out too. The fix is to list the folder that the link points to rather than the link itself.